**From event to activity type: CLI ceilings, SAML settings and Claude projects**

When an admin puts a per-op permission ceiling on a plugin CLI, or clears one, Anthropic's Compliance API feed logs `cli_plugin_exec_policy_updated`. A public sector organization's updated SAML IdP (identity provider) configuration is filed under `claude_pubsec_identity_configured`. For Claude projects, a view of the project yields `claude_project_viewed`, while setting, changing or removing the values of its tag keys yields `claude_project_tags_updated`.